**Q: Designs are done in Merch Maker. Don't want to chase 30 people for shirt sizes. Options?**

Share a group-buy link. Merch Maker, the custom merch plugin for Claude, offers three ways to finish once your designs are ready, according to its marketplace listing:

1. Order for yourself or for the team.
2. Share a group-buy link so that everyone picks their own size.
3. Publish a small storefront.

The second route fits your case, since each person chooses a size through the link. Payment and checkout happen on merchmaker.ai and never in the chat, and Merch Maker does not place an order or take payment on its own.